SPIFFE IDs are stable URIs, one assigned to every workload, written as `spiffe://<trust-domain>/<path>`. SPIRE delivers the identity on demand through the Workload API as a JWT-SVID, which is an ordinary signed JSON Web Token (JWT). The token's `sub` claim holds the SPIFFE ID. In Anthropic's Workload Identity Federation for the Claude API, this ID is what a federation rule matches.